Prompt cache reads on Claude Platform are billed as a fraction of a model's base input price, and the fraction differs by model. Claude Fable 5 bills 10%, which turns its $10 per million input tokens into $1. The rate is 2.5% on Claude Fable 5.2, Claude Fable 5.1, Claude Mythos 5.2 and Claude Mythos 5.1. It is 5% on Claude Opus 5.6, Claude Opus 5.5, Claude Sonnet 5.6 and Claude Sonnet 5.5.